# Worked example: moving to a new Mac with a different user name

Priya uses Claude Desktop on third-party (3P), including the **Code** tab. Her new Mac has a different home-directory path, and her administrator has enabled export and import.

**On the old Mac.** She opens **Settings > Import & export** and clicks **Export…**. The dialog offers Last 30 days, Last 90 days or Everything. A design or slide deck made in an excluded session stays behind, so she picks Everything, clicks **Export** and chooses where to save the zip file. She reads the last screen, which lists what the export left out. The file is unencrypted and would reveal an API key she once pasted into a chat, so she keeps it private and transfers it by a method her organization allows.

**Preparing the new Mac.** Claude Desktop is already set up there. Priya copies the folders of her Code sessions and Code scheduled tasks. Because her home path changed, each goes to the same place under the new home folder. She opens every folder in the **Code** tab and clicks **Trust workspace**.

**Importing.** In **Settings > Import & export** she clicks **Import…**, then **Choose file…**, selects the zip file, continues to **Review** and clicks **Import**. Asked whether the export is her own, she clicks **Import as my own**, which is meant only for a file the user made.

**Finishing.** She notes the folders on the last screen and accepts each project's instructions on its page. She copies her folders and attaches them again with **Add** next to **Folder**. Then she turns on the plugins, skills and scheduled tasks she wants, sets up her local MCP servers and reconnects her connectors. With the file no longer needed, she deletes every copy.